**The Primary Owner and role-restricted tasks in Claude organizations**

Claude Team and Enterprise organizations tie several administrative tasks to roles such as Admin, Owner, and Primary Owner. The Primary Owner role is unique: an organization has only one at any time.

For a new Claude Enterprise organization, the role begins with an invitation. Anthropic provides the organization and invites the Primary Owner, who has the usual 21 days to accept. After that period the invitation expires, and the remedy is to contact the account manager.

Because only one person can hold the role, giving it to a colleague is a transfer. The current Primary Owner clicks the Role dropdown next to the new user and selects "Primary Owner." A modal then asks for the new Primary Owner's email address, and typing it confirms and completes the transfer.

One task assigned to the Primary Owner involves the Admin API. On Claude Enterprise, in beta, a member can be signed out everywhere programmatically, which ends their sign-in sessions on every device without removing them from the organization. The Primary Owner creates an API key with the `write:members` scope and then calls:

```
POST /v1/organizations/users/{user_id}/sign_out
```

The Primary Owner can't be the target of "Sign out everywhere."

Visibility of seat types also depends on role. Seat types such as Standard and Premium appear in the Tier column of Organization settings > Members, which only Admins and above can see. A member who is not an Admin, Owner, or Primary Owner can't view even their own seat type in Claude and has to ask an Owner or Admin.